**Decision Guide: Who Must Hear About This Event, and How Fast?**

A study site following a protocol drafted with Anthropic's clinical-trial-protocol skill (anthropics/healthcare repository) can route a safety event with these questions. The skill's protocols are preliminary and need professional review before use.

**Did it happen after the 30-day follow-up period?** A late event still counts as an adverse event (AE) when the participant contacts the site and the event is potentially related to the intervention.

**Is it non-serious?** It goes to the sponsor with the scheduled data transmission, typically weekly or monthly. The sponsor monitors that data for trends and signals.

**Does it meet serious adverse event (SAE) criteria?** The site calls or emails the sponsor's safety contact within 24 hours of becoming aware. Incomplete information is acceptable at first, because the full SAE form is due within 24-48 hours and updates continue until resolution.

**Is it an event of special interest?** All such events, which the protocol singles out for special monitoring, reach the sponsor within 24 hours. In a device trial they are malfunction, migration or displacement, fracture or breakage, surgical site or device-related infection, need for removal or revision, and thrombosis or embolism related to the device.

**Did the device fail to operate as intended?** That is a malfunction. Both the sponsor and the manufacturer are told immediately, and the device may need to be returned for analysis.

**Does the institutional review board (IRB) need a report?** Three categories are reportable: SAEs that are both unexpected and related, deaths, and protocol deviations involving increased risk. The IRB's own requirements set the timing, typically 5-10 calendar days for unexpected related SAEs. Every SAE also appears in the summary for annual continuing review.